**Bringing workplace context into Claude: the October 2025 announcement**

Spending less time gathering information and more time on decisions was the aim Anthropic gave for two additions to Claude on October 16, 2025. One addition lets Claude search across an organization's connected tools, and Anthropic calls it enterprise search. The other links Claude to Microsoft's productivity suite through the Microsoft 365 connector. Both appeared in the same Anthropic post, "Claude and your productivity platforms."